Three things happen in order each time a webhook wakes a self-hosted worker for Claude Managed Agents (beta). First an event arrives telling the handler to start the worker. Next the handler drains the work queue of its self-hosted environment, claiming items from it. Finally each claimed item goes to an SDK method that processes it. The event in the first step is `session.status_run_started`, and the method in the last step is `HandleItem()` for Go, `handleItem()` for TypeScript, or `handle_item()` for Python.